Claude Haiku 5.5 targets workloads where requests are numerous and latency matters. Typical examples are classification, routing, extraction, and subagent tasks. The model supports adaptive thinking, in which it determines when and how much to think, along with the `effort` parameter for trading response quality against speed and cost. It also offers a 1M token context window and up to 128k output tokens.